The DeepL plugin is an entry in the Claude marketplace, found at claude.com/marketplace/plugins/deepl. It translates both text and entire documents across 100+ languages, and the user does this from within a Claude chat. The listing sums up the plugin with the statement "DeepL brings high-accuracy translation into Claude," which is the listing's own description of its translation quality.